A pull request for a concert-ticketing site's Java FAQ assistant adds `anthropic-java-bedrock` to the build. The reviewer checks the project brief, which says the company uses Claude Platform on AWS, and flags the dependency as the wrong one.

The reviewer is right. In the Anthropic Java SDK these are two separate artifacts: `anthropic-java-aws` is the one for Claude Platform on AWS, and `anthropic-java-bedrock` is the one for Bedrock. The fix is to swap in `anthropic-java-aws`. It does not replace the main library. It is added beside `anthropic-java`, and both carry the same version. The build already contains this Gradle line:

```groovy
implementation("com.anthropic:anthropic-java:3.24.0")
```

So `anthropic-java-aws` goes in at `3.24.0` as well.